The 0.x to 1.x upgrade of the Anthropic Python SDK crosses a major version. It comes with breaking changes, so code written for a 0.x release may need edits, and it sets a new minimum Python version, so the interpreter in use has to be checked as well. The breaking changes with before/after code, the minimum version and the upgrade command are given in `MIGRATION.md` in the `anthropics/anthropic-sdk-python` repository.